**I'm new to Zoom development and setting up my first Team Chat app with the partner-built Zoom plugin for Claude. I assumed I only need the client ID and that the secret is optional. Have I got that right?**

No, both values are required. The Team Chat environment variable reference in the Zoom plugin, part of Anthropic's knowledge-work-plugins repository, marks `ZOOM_CLIENT_ID` and `ZOOM_CLIENT_SECRET` alike as required `.env` keys. They do different jobs: `ZOOM_CLIENT_ID` is the Team Chat app's OAuth identity, and `ZOOM_CLIENT_SECRET` is used for the OAuth token exchange. You will find the two in the same place. In Zoom Marketplace, open your Team Chat app and go to App Credentials.